**Q: I was going to write "escalate if the matter seems serious" on my new template, but I suspect Anthropic's legal plugin would call that too vague. Am I right?**

You are. An escalation trigger is a condition under which a template should not be used, and the Template Creation Guide in the legal-response skill (`/legal-response`) of Anthropic's Legal Productivity Plugin says: "Be specific: vague triggers are not useful". The guide asks two questions at this step: what situations should not use this template, and what characteristics indicate that the matter needs individualized attention. The skill's universal triggers, which apply to all categories, show a more specific style. One of them is "The inquiry is from a regulator, government agency, or law enforcement".